**Upgrading a Legacy ZDR workspace to EFS**

*I believed any workspace could be switched to EFS in place. Ours is on Legacy ZDR. What's the conversion procedure?*

Switching in place isn't possible for that workspace. Enterprise Frontier Safeguards (EFS) can't be turned on for a workspace that's on Legacy zero data retention (Legacy ZDR), so you need to create a new workspace.

Two other kinds of existing workspace on Claude Platform are also special cases. The Default Workspace is excluded from turning on EFS, so it isn't a fallback. A workspace that's linked to one customer follows the rules for linked workspaces rather than the usual steps. Any other existing workspace can have EFS turned on, through the Claude Console or the Admin API.